AWS KMS is the sole key service for customer-managed encryption keys (CMEK) on Claude Platform on AWS. Keys from Google Cloud KMS or Azure Key Vault cannot be registered. An eligible KMS key meets three placement conditions: it is single-region, it lives in the same AWS account as the workspace it is attached to, and it lives in that workspace's region.